**Q: Which Claude models work with server-side fallback? We run `claude-sonnet-5-5` and `claude-opus-5`.**

Both of yours are covered. Server-side fallback, the beta feature in which the Claude API retries a refused request on another model, supports ten models:

- Fable: `claude-fable-5-2`, `claude-fable-5-1`, `claude-fable-5`
- Mythos: `claude-mythos-5-2`, `claude-mythos-5-1`
- Opus: `claude-opus-5-6`, `claude-opus-5-5`, `claude-opus-5`
- Sonnet: `claude-sonnet-5-6`, `claude-sonnet-5-5`

To use the feature with any of them, send the beta header `server-side-fallback-2026-07-01`. It is available on the Claude API and on Claude Models on Google Cloud (Anthropic managed).